# Decision Guide: Rely on the MCP Inspector, or Handle It Yourself?

The MCP Inspector (v2) defends against untrusted servers, within limits. Its destination guard is the check that keeps server-named OAuth URLs away from link-local and cloud metadata addresses.

| Situation | Who handles it |
| - | - |
| An OAuth URL redirects | The Inspector. Every hop is re-checked, and a hop to another origin keeps only content-negotiation headers. |
| A hostname uses DNS rebinding | The Inspector. It connects to the same address that it checked. |
| You run behind `HTTPS_PROXY` | Your proxy. It resolves hostnames, so it must keep metadata addresses out of reach. |
| Server Card or AI Catalog requests | The Inspector. The web client sends them through its backend, under the guard. |
| The **CORS (this browser)** hosting probe | Not guarded. The page sends it so that the browser's own CORS policy is tested. |
| The MCP endpoint you configured | You. The guard never covers it. |
| A URL elicitation (a server's request to open a URL) with a scheme other than `http` or `https` | The Inspector. It refuses and shows the reason. |
| Credentials in the Network tab | Shared. Headers and bodies show as `••••••••`, but values are kept as sent and **Reveal** displays them. |

**Should you believe a Server Card?** Consider it advisory. The live connection's value wins any disagreement, with the difference shown. Plain HTTP and private hosts are accepted for local and LAN servers, yet `extensionsInfo` is used only from a card fetched over HTTPS from the remote URL's own origin without a cross-origin redirect. Inline catalog entries never meet that bar. Everything else is labeled untrusted and never acted on, and a redirected card names each origin on its path.